`claude_code_trusted_devices_required` and `cowork_trusted_devices_required` are the Claude Compliance API's update types for trusted device settings, one per product. The former records a change to an organization's Claude Code trusted devices setting, and the latter records a change to its Cowork trusted devices enforcement setting. Both belong to the `updates` array of a `ClaudeOrganizationSettingsUpdated` activity from `GET /v1/compliance/activities`, and both have optional boolean-or-null `current_value` and `previous_value` fields.

```json
{
  "type": "cowork_trusted_devices_required",
  "current_value": true,
  "previous_value": false
}
```